Short prompts, very long answers: that is the traffic of a screenwriting assistant that expands one-line pitches into full scenes with Claude Fable 5.2 and `speed: "fast"`. The developer wants a dashboard tile showing how close the app is to running out of fast output capacity.

Responses carry three headers about fast mode's output token limit. `anthropic-fast-output-tokens-limit` gives the maximum fast mode output tokens per minute, `anthropic-fast-output-tokens-remaining` gives how many are left, and `anthropic-fast-output-tokens-reset` gives the time when the output limit resets. The tile can be fed from those values.

To look at the fast mode rate limits without sending a request, the developer opens the Rate limits page in the Claude Console at platform.claude.com/spending/rate-limits. These limits are dedicated to fast mode and are separate from the standard rate limits.